A form in a drone-photography company's internal portal lets staff request a Claude bot identity and type any label they like. Entries so far include `Aerial Edits (v2)` and two separate requests for `editor`. The developer needs to know what to validate before calling Anthropic.

The portal creates Workload Identity Federation (WIF) resources through the Claude Admin API: service accounts (non-human identities), federation issuers (registered OIDC providers) and federation rules (which bind the two). For all three, `name` must match `^[a-z0-9-]+$`, so only lowercase letters, digits and hyphens are allowed, and the length must be 1 to 255 characters.

`Aerial Edits (v2)` breaks the pattern with capitals, spaces and parentheses; `aerial-edits-v2` fits. Names must also be unique within the organization for each resource type, so two service accounts cannot both be `editor`, and the second request needs another name.